**One Slack channel behaves differently from its siblings in Claude Tag**

*I never set an environment on this channel, so I assumed it runs without one. Why doesn't it match the others?*

An empty setting on the channel doesn't settle the question. In Claude Tag (Claude in your Slack channels), settings live on scopes: the Slack page at the root, each workspace under it, and channels under those. `Environment` is the cloud environment a scope's sessions run in, and it sets their network access level. A channel with no `Environment` of its own can still run sessions on one set on its workspace or on the Slack page, so check both of those pages as well. Several Advanced settings also offer `Inherit`, which follows the scope above.